The optional properties of a `user_config` field, an install-time setting in an MCPB v0.4 manifest, include `default`, `required`, `multiple`, `min` and `max`. `default` pre-fills a value and supports `${HOME}`, the user's home directory. `required`, when `true`, blocks the install until the field is filled. `multiple`, when `true`, lets the user enter several values as an array. `min` and `max` are numeric bounds for `type: "number"`.

```json
"maxResults": {
  "type": "number",
  "title": "Max results",
  "description": "Maximum items returned per query.",
  "default": 50,
  "min": 1,
  "max": 500
}
```